**Q: I already have a file with a `## Plant context` heading. If I drop it into Claude for Manufacturing and say "save this as our plant setup," does it get saved straight away?**

It is checked and shown to you first. The plugin's onboarding skill treats a `## Plant context` file as a dropped plant profile and tells Claude to check it with:

```
plant_setup.py render --profile <file> --out <a new folder>
```

That command refuses rate values and emails. Claude then shows you the profile together with its gaps. It saves the profile only on a yes given in a later turn, in the same way that Step 11 of onboarding writes one. Any questions that follow cover only what your file leaves out.